Imagine an application whose Claude API traffic climbs steeply on the morning of a product launch. Before August 11, 2025, a scenario like this would have returned 529 (`overloaded_error`) errors. Anthropic's note of that date said that some customers might now see 429 (`rate_limit_error`) errors after a sharp increase in usage. The reason it gave for those 429 responses was the API's acceleration limits.